`client.Messages.Batches.Cancel` and `client.Messages.Batches.Delete` are two separate methods in the Anthropic Go SDK. `Cancel` sends POST /v1/messages/batches/{message_batch_id}/cancel and returns `(*anthropic.MessageBatch, error)`. `Delete` sends DELETE /v1/messages/batches/{message_batch_id} and returns `(*anthropic.DeletedMessageBatch, error)`. Both take a context, the batch ID as a string, and a body value whose type is specific to the method.

```go
// Signatures
client.Messages.Batches.Cancel(ctx context.Context, messageBatchID string, body anthropic.MessageBatchCancelParams) (*anthropic.MessageBatch, error)
client.Messages.Batches.Delete(ctx context.Context, messageBatchID string, body anthropic.MessageBatchDeleteParams) (*anthropic.DeletedMessageBatch, error)
```